Picture a Go service in which Claude has just asked to run `send_email`, and the program decides that the call should not happen. Adjusting the request parameters at that point will not prevent it, because the adjustment applies only to requests sent afterward, while the tools already requested run regardless. Those parameters live in `runner.Params` on `BetaToolRunner`, the beta tool runner of the Claude API's Go SDK, and that field is not a denial mechanism. Refusal has to come from the tool's handler, which checks approval before doing anything.